The code `thread_not_found` arrives in a 404 error when a continue request targets a message thread that the Claude Messages API can no longer extend. Message threads are a beta feature holding conversations on the server briefly. Recover by replaying: send everything, new messages included, with `system` and `tools` in a create request, then continue from the `id` it returns. The SDK thread helper replays for you. By hand in Python, using values your application kept:

```python
client = anthropic.Anthropic()

replayed = client.beta.messages.create(
    model="claude-opus-5-6",
    max_tokens=1024,
    system=system_prompt,
    tools=tools,
    messages=history + new_messages,
    thread={"type": "create"},
    betas=["message-threads-2026-08-12"],
)
```